A translation agency has revoked its keys, removed its connectors and archived the link between Claude and its glossary server. Then it learns that the leak may have come from an administrator's login, or possibly from the server itself. Is the work done?

For a research preview MCP tunnel in claude.ai whose banner said "This is a beta tunnel", completing the response means following the first of these cases that applies, if any:

* **A private key, cluster or host could be exposed.** Use the procedure for a compromised MCP tunnel. Each of the three counts as one of its cases, and it handles a possibly exposed Owner's account too.
* **An Owner's account could be exposed.** Secure the account and check each tunnel.

Since the agency's host is in doubt, the first case applies and covers the login as well.